**Idempotence of Remove Federation Rule Workspace (Claude API)**

Remove Federation Rule Workspace, the Claude API endpoint that removes a workspace from a workload identity federation rule, is idempotent: sending the same removal more than once has the same effect as sending it once.

```http
DELETE /v1/organizations/federation_rules/{federation_rule_id}/workspaces/{workspace_id}
```

In the response, `workspace_id` is the tagged ID of the workspace named in the delete request.